**Q: Surely I still need to dig the text out of the response and run it through a JSON parser myself, even with structured outputs in Claude's Python SDK?**

That step is handled for you. When you call `client.messages.parse()` with a Pydantic model in `output_format`, the Python SDK places the parsed result on `response.parsed_output`. Structured outputs make the response follow the schema you sent, and this attribute is where you read it:

```python
from pydantic import BaseModel

client = Anthropic()


class Classification(BaseModel):
    category: str
    sentiment: str


response = client.messages.parse(
    model="claude-opus-5-6",
    max_tokens=1024,
    output_format=Classification,
    messages=[{"role": "user", "content": "Classify this feedback: Setup was easy."}],
)

print(response.parsed_output)
```

The last line prints the structured classification that `claude-opus-5-6` returned for the feedback.